**Is there suggested wording for cutting a wait short because someone in the chat spoke up?**

Yes. With async tools on the Messages API, Claude calls the `wait` tool when it has nothing to do until a slow call returns, and your application holds that call unanswered. When a user message arrives, stop holding, answer the wait, and place the user's text last in the same message. If an async call stays running, Anthropic recommends ending the answer's `content` with a space followed by this text:

```text
If a message from the user follows that you have not answered and it needs a tool call, make that call now. Otherwise write your reply in a response with no call, even if you can only say that the work is still running. Do not call wait in that response.
```